Smartsheet's 9-agent SDLC template is a setup that the company's engineering team built with Claude Code for the software development lifecycle (SDLC). It covers architecture planning, implementation, code review, merge request processing and accessibility remediation. Drew Garner, Smartsheet's SVP of AI & Data Platform, said Claude Code became central to "a mental model shift from writing code to directing an AI team."